**Annotated spec: a museum visitor app built on the Claude API**

Each feature below is marked "tool" or "plain request". A tool is an operation with a schema that Claude can call. The criterion is whether the feature demands something Claude cannot accomplish from text alone.

**Translate a wall label the visitor pastes in.** Plain request. Translation comes from training, and a tool round trip would add nothing.

**Condense a long exhibition essay to five sentences.** Plain request. The essay is in the message, and summarizing needs no outside operation.

**Answer "What is fresco painting?"** Plain request, for two reasons. It is general knowledge, and it is a one-shot exchange with no side effects. With no operation to run, a tool would sit idle.

**Tell the visitor which gallery holds a given object.** Tool. Locations are kept in the museum's collection database. Tool use is the bridge from a visitor's casual question to an existing system of that sort, whether a database, an internal API or a filesystem.

**Route feedback to the right department.** Tool. The draft spec had Claude write a sentence such as "This should go to facilities" and had the app match department names with a regex. Parsing free-form text to recover intent means the structure is in the wrong place. A `route_feedback` tool, defined by the app, puts the fields in its schema, which enforces the shape. Claude's decision then reaches the app as the JSON arguments of a `tool_use` block:

```json
{"department": "facilities", "summary": "Lift on level 2 is out of service"}
```

Three of the five features ship without tools. The other two use them to reach the museum's data and to get specific fields instead of prose.